**I'm new to the equity-research plugin. Once the model is built, what does Claude check first?**

In Anthropic's GitHub repository anthropics/financial-services, the initiating-coverage skill closes the Task 2 (Financial Modeling) workflow with Step 9, Quality Check, a 10-item checklist for model integrity. The first five items tell Claude to test the formulas by spot-checking calculations, change an assumption and confirm the model updates correctly, test scenario switching, verify the color coding, and check that the balance sheet balances for all years. The color coding to verify is blue/black/green: blue text for hardcoded inputs, black for formulas and calculations, and green for links to other sheets.